**Design note: access and retention in Claude's Google Workspace connectors**

The Gmail, Google Calendar, and Google Drive connectors are available for all users on Claude and Claude Desktop. Their reach is bounded at several points.

*Organization.* Team and Enterprise plans add a first step: until an Owner or Primary Owner enables the connectors at the organization level, individual users cannot authenticate.

*Identity.* Each user authenticates directly with a Google account before using the connectors, and Claude can access data for that connected account only.

*Permissions.* Claude mirrors what the account can already see in Google Workspace. Existing sharing settings apply, so connecting to Claude does not expose a document the user could not open in Google.

*Trigger.* Access happens only when the user explicitly asks a question or requests an action that requires the data, and Claude retrieves the minimum information needed. The user does not have to pick tools. A question that needs Gmail, Calendar, or Drive is enough for Claude to detect which ones to use. Claude Meetings (beta) also uses the Google Calendar connection and works differently.

*Visibility.* Responses carry citations showing which emails, calendar events, or documents served as sources. Links to the originals are included when available, and follow-up questions can dig deeper into any of them.

*Retention.* Retrieved data is stored on Anthropic servers and kept with the chat in which it was retrieved. The chat is therefore the unit of deletion: a user who asked Claude to summarize a week of email removes that retrieved data by deleting the chat.